**Textbook passage: how a toolset becomes part of an agent in Rust**

In Managed Agents (beta), an agent definition combines a model, a system prompt and tools. Anthropic's Rust SDK assembles the agent toolset as a separate value and then attaches it to the agent's creation params.

The toolset's type is `BetaManagedAgentsAgentToolset20260401Params`, found in `anthropic::types::beta::agents`. It has two kinds of setting. The default config, a `BetaManagedAgentsAgentToolsetDefaultConfigParams` passed to `.default_config(...)`, is where the permission policy is stated. Per-tool configs are appended with `.add_config(...)`, which is chained once for each tool being configured, such as web fetch or web search.

Once a `toolset` value exists, a coding agent on `claude-opus-5-6` is created in two statements:

```rust
let params = AgentCreateParams::builder()
    .name("Coding Assistant")
    .model("claude-opus-5-6")
    .build()
    .system("You are a helpful coding assistant.")
    .add_tool(toolset);
let agent_id = client.beta().agents().create(params).await?.id;
```

The second statement begins at `client.beta()`, as all Managed Agents calls in the crate do. No beta header appears in the code, because the method adds its own.

Network access is absent from this definition. The toolset decides whether the web fetch and web search tools are enabled, whereas networking is part of the environment, configured with `BetaCloudConfigParams::new().networking(...)`.

The `agent_id` on the final line identifies a persistent agent. A project that creates agents from Rust runs this code during setup and stores the ID. The recommended alternative is to define the agent in a version-controlled file and sync it with the CLI command `ant apply`.